# Five misconceptions about the MCP connector

The MCP connector, a beta feature, links Messages API requests to remote Model Context Protocol (MCP) servers. Five beliefs about it turn out to be wrong.

**"It implements the whole MCP specification."** It does not. Out of everything the specification offers, tool calls are the one capability currently supported.

**"Tool calls only means text only."** The connector can get images from MCP tools. Charts and screenshots are two examples.

**"Attaching a server sends every related question to it."** A supported model such as `claude-opus-5-6` calls a tool when the request matches that tool's described capability. General knowledge questions about the service get a direct answer. With Notion attached, "how do Notion databases work?" produces no call, while "what's in my Projects database?" triggers the tool.

**"MCP servers are set up the same way in every Claude product."** The Messages API takes `mcp_servers` and a matching `mcp_toolset` in `tools` on each request. Managed Agents has the servers declared on the agent. There, each session supplies credentials by referencing a vault, and the agent definition holds no secrets.

**"It exists only on the Claude API, and it qualifies for zero data retention."** Both halves are mistaken. The beta runs on four platforms: Microsoft Foundry, Claude Models on Google Cloud (Anthropic managed), Claude Platform on AWS and the Claude API. The feature is not eligible for zero data retention (ZDR), and data is retained according to standard policy.